**Hi! New admin on our company's Claude Enterprise plan. Where do I actually go to make a role for one of our teams, and what will I have to fill in?**

You'll need Owner or Primary Owner access, or a custom role with Identity & Access set to Manage. Then:

1. Open Organization settings > Roles.
2. Click "Add role" and give the role a name.
3. Work through its four tabs.
4. Click "Save," and repeat for each role you've planned.

Each tab handles one kind of access. Capabilities is where you choose the features the role grants. Permissions holds admin permissions, which delegate parts of administration. Connectors controls the role's connector permissions. Models sets which models the role can access, along with a default model for the role.